After a find-and-replace that changed every TypeScript Agent SDK import to `@anthropic-ai/claude-agent-sdk/core`, Yuki's tutoring app no longer builds. The failures are in two places: the history screen, which calls `getSessionMessages()`, and a setup file that uses `InMemorySessionStore`.

The `/core` entry is a separate entry point for applications that bundle the SDK with their own dependencies, and it doesn't carry everything that the package root does. The `getSessionMessages()` function and the `InMemorySessionStore` class are two examples of exports that `/core` excludes. An app that needs such an export should use the root entry:

```typescript
import { query, getSessionMessages, InMemorySessionStore } from "@anthropic-ai/claude-agent-sdk";
```

Yuki's first idea is to switch back only the two broken files. That would load both entries in one process, which yields two copies of the SDK's classes and state. She moves all of the process's imports back to the root.